Analysts, PMs, operators, researchers, marketers and lawyers are the knowledge workers that Anthropic's Claude product matrix names as the primary users of one Claude surface. That surface is best for knowledge work that crosses apps and involves files and multiple tools, and the place it runs is the Claude desktop app. In the matrix, a when-to-use-what table that also covers Chat and Claude Code, this entry belongs to Claude Cowork.